# How to find out why a plugin isn't loading in @Claude

@Claude is the agent that answers when it is tagged as `@Claude` in a connected chat surface, and remote Claude Code sessions stand behind it. Suppose you configured a plugin or skill for it in admin settings and that plugin or skill isn't loading. The claude-tag-troubleshoot plugin, from the anthropics/claude-tag-plugins repository, handles this case.

**1. Work from a running session.** The diagnostic operates from inside a running session, and the command examines the current one.

**2. Run the command.** Its full name is:

```
/claude-tag-troubleshoot:debug-plugins
```

A short form is also available:

```
/debug-plugins
```

Either form runs the skill named `debug-plugins` against the current session.

**3. Know what gets inspected.** The `debug-plugins` skill is a step-by-step diagnostic that runs in the container. It looks at three things: the mount directories, the launch command and the startup logs. From these it determines which of the configured plugins and skills loaded, which ones failed, and the reason for the failures.

**4. Read the report.** The command reports its findings together with specific fixes.

Diagnosis is one of two jobs that claude-tag-troubleshoot performs. If your question turns out to be about how @Claude is configured, the same plugin also explains the configuration model: agents, agent scopes, identity profiles, connections, GitHub repos and custom instructions.